A property-management company built its own trace receiver for a Claude-based tenant chat. The handler writes every incoming batch to a slow database and replies only afterward. In the Claude Console, the export keeps showing a Timeout error, although the server eventually finishes each request.

The Claude API sets firm time limits when it delivers OpenTelemetry spans to a destination's endpoint. On each request, the TLS handshake has to complete within 5 seconds, and the endpoint has to send its response headers within 5 seconds. A whole delivery is cut off after 10 seconds, and that total includes any resend, such as the uncompressed repeat that follows a rejected gzip request.

The handler is missing the 5-second window for response headers. Accepting the batch, responding promptly and doing the database write afterward keeps it inside the limit. Timed-out deliveries are retried later, a limited number of times.